# Budget worksheet: counting input for a thinking agent on Claude Opus 5.6

A token budget for a tool-use loop with thinking and prompt caching on the Claude Messages API needs three `usage` fields per request. `cache_creation_input_tokens` counts tokens before the cache breakpoint that are written to a new entry. `cache_read_input_tokens` counts tokens before the breakpoint that were cached earlier and are fetched now. `input_tokens` counts the tokens after the last breakpoint.

**Line 1: know what each request stores.** A request caches its own content and never the response it produces. With the breakpoint on a tool result, the stored prefix consists of the user message, the earlier thinking block, the `tool_use` block and that tool result. Claude Opus 5.6's new reply can enter the cache only when a later request sends it back.

**Line 2: include the thinking.** Thinking blocks that are read from the cache count as input tokens in usage metrics. A budget that tallies only visible text and tool output comes out too low.

**Line 3: add all three fields.** Suppose, as an illustration, that one request reports 6,000 tokens read, 900 written and 40 in `input_tokens`. The total input is 6,000 + 900 + 40 = 6,940 tokens. In Python, given a `response` from `client.messages.create`:

```python
usage = response.usage
total_input_tokens = (
    usage.cache_read_input_tokens
    + usage.cache_creation_input_tokens
    + usage.input_tokens
)
```

The gap can be much wider. A request with 100,000 tokens read, none written and a 50-token user message after the breakpoint totals 100,050, although `input_tokens` shows 50.